**I've used Claude Code for a while, and my understanding is that the Base Action picks up my repo's CLAUDE.md and .mcp.json the same way Claude Code normally does. Is that right?**

Yes, as long as those files are in the working directory. Running the Claude Code Base Action in a directory is equivalent to running Claude Code in that directory. Claude reads project-level configuration, including `.claude/`, `CLAUDE.md` and `.mcp.json`, from the working directory, and the action's own setup steps run from there too. This has a security consequence. The Base Action enforces no trust boundaries itself, so whatever configuration sits in that directory is what Claude reads, and the caller is responsible for making sure the working directory is trusted.